"WideSearch: Benchmarking Agentic Broad Info-Seeking" (Wong et al., arXiv:2508.07999, 2025) introduces a test of broad web research. Each answer is a table with many rows, graded for completeness and accuracy. When Anthropic compared effort levels of Claude Fable 5 on WideSearch for its Claude Platform cost guide, it used 200 problems and 3 runs per configuration, carried out August 1 to 2, 2026.